**`type` and `name` in the text editor tool definition**

`type` and `name` hold two different strings when the text editor tool is declared in a Claude Messages API request:

```json
{"type": "text_editor_20250728", "name": "str_replace_based_edit_tool"}
```

`text_editor_20250728` fills the `type` key and identifies the tool version. `str_replace_based_edit_tool` fills the `name` key, and this is the value that comes back in the `name` field of Claude's `tool_use` blocks, the content blocks through which Claude requests a file operation.